`enabled` controls whether Claude is on in a Claude Tag channel or workspace (beta, Claude Enterprise organizations only), and Claude is on when no settings level sets it. Omitting it in Terraform clears the stored value so that the inherited one applies. Clearing a stored `false` turns Claude on unless the inherited value is `false`. Clearing a stored `true` turns Claude off if the inherited value is `false`. To keep Claude off, declare it in `settings`:

```hcl
enabled = false
```